**After switching our Bedrock account to retention mode `none`, how do I verify the Claude models that never showed up in the earlier check? And what if one fails?**

Send each of them a test request. The earlier check, which lists a model's `allowed_modes`, exists only on the `bedrock-mantle` endpoint, so it can miss models that Amazon Bedrock offers only on `bedrock-runtime`. Those models get tested once the mode is `none`.

If Bedrock answers the request, your account can use that model with zero data retention (ZDR) for your end customers. If Bedrock returns a `ValidationException` about the retention mode, set the account back to the mode it had before and contact your Anthropic account team. Note the current mode before changing it so you have the value to restore.